**Flagging retiring API surface in a Tier 1 MCP SDK**

Oskar helps maintain a Tier 1 Model Context Protocol (MCP) SDK for Java. A specification revision that retires a capability has just been released, and he plans to mention it in the README and leave the code alone.

A README note does not meet the MCP feature lifecycle policy. Once the revision in which a feature becomes Deprecated is released as Current, Tier 1 SDKs must mark the corresponding API surface deprecated in their next release, using the language's native mechanism. Examples are:

- Java: `@Deprecated`
- .NET: `[Obsolete]`
- TypeScript: `@deprecated` JSDoc
- Go: the `Deprecated:` doc convention

Oskar therefore applies `@Deprecated` to the affected Java API in the next release. Where the mechanism permits, the marking references the deprecation Specification Enhancement Proposal (SEP) and the earliest removal date.